**Interview question with a model answer: the limits of automatic caching on the Claude API**

*Interviewer:* The Claude API offers automatic prompt caching through a single top-level `cache_control` field. Why would anyone still attach `cache_control` markers to individual content blocks?

*Candidate:* The top-level field gives exactly one breakpoint, meaning one point up to which the prefix is cached. Imagine a travel planner whose tool definitions are permanent, whose destination context is refreshed daily, and whose conversation changes each turn. That prompt has several stability boundaries, and marking them takes explicit markers.

*Interviewer:* What about lifetimes?

*Candidate:* Giving one block a 1-hour TTL and another a 5-minute TTL is possible only with explicit markers. Order matters as well: the longer-lived entries go earlier in the prompt than the shorter-lived ones.

*Interviewer:* Any case related to size?

*Candidate:* A turn that appends more than 20 positions. The lookback window is 20 blocks, so the previous cache entry can be missed, and I would use explicit breakpoints for such turns. When counting, a run of consecutive `tool_use` blocks is one position, and so is a run of `tool_result` blocks.

*Interviewer:* Must the planner give up automatic caching to use markers?

*Candidate:* No, the two can share a request. I would watch for two documented 400 errors. A request has 4 breakpoint slots and the automatic breakpoint needs one, so 4 explicit markers plus the top-level field fails. The other failure is an explicit marker on the last block whose TTL disagrees with the top-level field's TTL. For the planner, I would keep explicit markers to 3 at most and leave the last block unmarked.